**Token counting takes the full conversation, not `thread`**

Token counting on the Claude API doesn't work with the `thread` parameter of message threads (beta): a token counting request that includes it returns a 400 error. To get a count for a threaded conversation, omit `thread` and supply everything directly, meaning all of the messages together with `system` and `tools`, even though continue requests on the thread leave those two fields out.